**Parallel tool calls and failed Bash commands in Claude Code**

Parallel tool calls, meaning several tool calls issued in the same batch, changed their failure handling in Claude Code 2.1.161 on June 2, 2026. A failed Bash command stopped cancelling the other calls in its batch. Each tool began returning its own result independently of the rest.